**Tracing a plan upgrade such as Team to Enterprise**

A move to a higher subscription plan, such as going from Team to Enterprise, leaves an entry in the Claude Compliance API activity feed at `GET /v1/compliance/activities`. The entry can show both sides of the change: the plan type that was in effect before sits in `old_plan`, and the plan type that resulted sits in `new_plan`. Either value may be omitted or null. These entries have the type `subscription_upgraded`.